**Outcomes of Claude Code's two retries when one is accepted**

Claude Code's "retry unchanged, then without earlier thinking" sequence can follow an unrecognized gateway `400` or `422` on a request carrying earlier `thinking` or `redacted_thinking` blocks. If the LLM gateway accepts the first retry, which repeats the same body, later requests still carry those blocks and the operator does nothing. If it rejects the first and accepts the second, which lacks the blocks, later requests omit them too. Action is needed then only when the gateway rewrites the upstream provider's error bodies.